A developer-productivity lead wants to know which integrations engineers reach for while coding with Claude, without activity from chat mixed in.

The `product` filter on the Claude API's Get Connector Usage endpoint limits results to a product surface:

```
GET /v1/organizations/analytics/connectors?date=2026-03-10&filter[]=product:claude_code
```

The value is one of `chat_cowork_unified`, `chat`, `claude_code`, `cowork` or `office_agent`. For her question, `claude_code` is the right one. If she later wants two surfaces together, she repeats `filter[]` with a second `product` value, and the two combine as OR. One value has a condition attached: `chat_cowork_unified` is accepted only where Chat and Cowork unified is available, so a script shared with other organizations should not assume it works everywhere. The endpoint itself is available to organizations on a Claude Enterprise plan and requires an API key with the `read:analytics` scope.